A nudge from `/legal-builder-hub:related-skills-surfacer`, given when the community has a skill for the work at hand, relies on knowing the user's most frequent task. Filtered results in `/legal-builder-hub:registry-browser` rely on the industry answer (tech, healthcare, finance, other), which also narrows the starter pack of recommended skills. The primary key for choosing that pack is practice area, an answer the surfacer uses as well. All three inputs are collected by the cold-start interview of the Legal Builder Hub plugin in anthropics/claude-for-legal.